**Using any language model for macOS automation**

Someone who wants an agent to control a Mac without being tied to one particular model can look at the "Bring Your Own LLM/VLM" approach. Under it, any language model can be used, and visual snapshots are supplied optionally, when needed. That is the claim made in the Claude marketplace listing for MacOS-MCP, an open-source MCP server that connects AI agents to macOS.